`capabilities.code_execution` in the Anthropic Terraform provider's `anthropic_models` data source is narrower than its name suggests. It reports whether code that the model runs in the code execution tool can call the request's other tools, as in programmatic tool calling and in dynamic filtering for web search and web fetch. Support for the code execution tool itself is a separate entry, `server_tools.code_execution`.

```hcl
data "anthropic_models" "example" {}

output "code_can_call_tools" {
  value = { for m in data.anthropic_models.example.items : m.id => m.capabilities.code_execution.supported }
}
```